**Q: Building a before/after diff for `ghe_configuration_updated`. Which fields pair up?**

Five settings have a new value and a matching `previous_` value in this Compliance API activity, which `GET /v1/compliance/activities` returns when an admin updates a GitHub Enterprise (GHE) configuration:

| New value | Value before the change | Type |
|---|---|---|
| `display_name` | `previous_display_name` | string |
| `github_app_client_id` | `previous_github_app_client_id` | string |
| `github_app_id` | `previous_github_app_id` | number |
| `is_active` | `previous_is_active` | boolean |
| `port` | `previous_port` | number |

A pair is recorded only when that setting changed in the update, and every one of these fields is optional and nullable. Your diff should therefore skip pairs that weren't recorded. Secret credentials have no pair, because their values are never recorded.